**Which scripts does run-checks.md list per environment?**

The `run-checks.md` example command in the plugin-dev command-development skill for Claude Code lists six plugin scripts, all under `${CLAUDE_PLUGIN_ROOT}/scripts/`. Four are for production: the full test suite, a security scan, a performance audit and a compliance check. Two are for non-production environments: basic tests and a quick lint.

```markdown
**For production environment:**
- Full test suite: !`bash ${CLAUDE_PLUGIN_ROOT}/scripts/test-full.sh`
- Security scan: !`bash ${CLAUDE_PLUGIN_ROOT}/scripts/security-scan.sh`
- Performance audit: !`bash ${CLAUDE_PLUGIN_ROOT}/scripts/perf-check.sh`
- Compliance check: !`bash ${CLAUDE_PLUGIN_ROOT}/scripts/compliance.sh`

**For non-production environments:**
- Basic tests: !`bash ${CLAUDE_PLUGIN_ROOT}/scripts/test-basic.sh`
- Quick lint: !`bash ${CLAUDE_PLUGIN_ROOT}/scripts/lint.sh`
```

Each line calls its script with `bash` through the inline !` execution syntax, and `${CLAUDE_PLUGIN_ROOT}` provides the portable path to the plugin's files.